**First time adding a Docker Compose host to an MCP tunnel in Claude Enterprise. I'm taking the `.env` values from the first host, so should the connect token come along as well?**

Give the new host its own connect token. The best practice for a tunnel with several installs of the tunnel stack is one connect token per install, whether the install is a cluster or a host. Revoking one token then keeps the other installs connected.

Some things do carry over from the first host. The `.env` values (tunnel ID, tunnel domain and image digests) come from its file, and an added host uses the first host's server certificate and certificate authority (CA). Those shared items are no reason to share the connect token.